**Review comments on a rollout plan for Enterprise Frontier Safeguards (Claude Platform)**

The plan under review reads: "Enable EFS on our shared `main` workspace. Only the Claude Fable 5.2 service will be affected. The other services call models with no retention requirement, so they stay as they are."

Enterprise Frontier Safeguards (EFS) is a beta form of Zero Data Retention for eligible organizations that use Claude's most capable models. Under it, Anthropic doesn't retain prompts and responses.

**Comment 1: the scope is wrong.** On Claude Platform, EFS has workspace scope. From the moment it takes effect on `main`, each request to each model in `main` falls under it. Models that don't require data retention get no exemption.

**Comment 2: split by workspace.** The goal is EFS for one service only, and separate workspaces are the way to get that. Give the Claude Fable 5.2 service its own workspace and set up EFS there.

**Comment 3: the plan omits routing.** A request lands in the workspace identified by the Developer API key or workspace ID that it sends. If the Claude Fable 5.2 service keeps sending the key for `main`, its requests stay in `main` and EFS won't apply to them. Add a step that switches the service to the new workspace's key or ID.

**Comment 4: the other services need no changes.** Adding a workspace doesn't alter `main` or any other existing workspace, and their Developer API keys remain as they are.

**Comment 5: record two limits.** EFS covers Messages API requests but not data that platform features store for their own use, such as Files API uploads or Batch API results. EFS is also not a HIPAA-eligible service, so protected health information must not be sent to the new workspace.